**Review questions for changes to a fork of the assistant-ui × Claude Managed Agents quickstart**

The project at `managed-agents/assistant-ui` in anthropics/claude-quickstarts pairs an assistant-ui chat interface with one Managed Agents session per conversation. Four questions help in reviewing a proposed change.

*Does the change alter how events are rendered?* That logic lives in `lib/managed-agents/reducer.ts`, one pure function from session events to assistant-ui messages, with no knowledge of React or fetch. A problem such as an approval gate that fails to show is traced by asking which branch of `applyEvent` handled the event. The setup guide's advice is to update the unit test before the mapping. `npm test` runs it, folding the golden turn from the wire protocol.

*Does it move the send ahead of the stream?* It should not. Events emitted before a Managed Agents stream attaches are not delivered on that stream. The browser therefore opens `/api/sessions/[id]/stream`, then posts the message, and holds that single tail open across turns and while approvals wait. `session-controller.ts` enforces the order.

*Does it claim to fix broken streaming?* Ask first whether the organization has token previews. The `event_deltas` parameter is part of the 2026-07-01 Managed Agents update, which rolls it out organization by organization. Without access, the parameter is ignored silently, `event_start` never arrives, and each reply lands whole. The quickstart's existing code path covers both cases, so whole replies are not a bug.

*Does it accept a session ID from the client?* Such an ID must be treated as untrusted. It becomes a path parameter in an API call made with the server's Anthropic credentials, and those credentials can see all sessions in the workspace, including those of other agents. In the quickstart, session routes pass the ID through `ownedSession()` in `lib/owned-session.ts`.